# Briefing: Bans Under the claude-code-action Code of Conduct

**Context.** The Code of Conduct in Anthropic's GitHub repository anthropics/claude-code-action assigns consequences through four levels called Community Impact Guidelines: 1. Correction, 2. Warning, 3. Temporary Ban and 4. Permanent Ban. Community leaders follow them when deciding how to respond to a violation. This briefing covers the last two.

**Temporary Ban.** Level 3 responds to a serious violation of community standards, including sustained inappropriate behavior. For a specified period, the person is barred from any sort of interaction or public communication with the community. No interaction with the people involved is allowed during that time, public or private, and unsolicited interaction with those enforcing the code falls under the same prohibition. A permanent ban may follow if these terms are violated.

**Permanent Ban.** Level 4 is for someone demonstrating a pattern of violation of community standards. That includes sustained inappropriate behavior, harassment of an individual, or aggression toward or disparagement of classes of individuals. The consequence is worded as "A permanent ban from any sort of public interaction within the community."

**Telling them apart.** Sustained inappropriate behavior appears in both descriptions. The code's wording differs in that level 3 speaks of a serious violation and level 4 of a pattern of violation, and only level 3 ends after a specified period.

**Raising a case.** Reports of abusive, harassing or otherwise unacceptable behavior can go to claude-code-action-coc@anthropic.com, which reaches the community leaders responsible for enforcement. According to the code, every complaint will be reviewed and investigated promptly and fairly, and all leaders must respect the reporter's privacy and security.